When a second call to Claude from the Python Agent SDK doesn't pick up where the first left off, the likely cause is the default of `query()`: every call starts a new conversation. There are two ways to keep a chat going. One is to switch to `ClaudeSDKClient`, which carries the conversation forward automatically. The other is to stay with `query()` and set one of two `ClaudeAgentOptions` fields, `resume` or `continue_conversation`:

```python
from claude_agent_sdk import ClaudeAgentOptions

options = ClaudeAgentOptions(continue_conversation=True)
```